`ToolSearchToolRegex20251119.Type.TOOL_SEARCH_TOOL_REGEX_20251119` is the value passed to `.type(...)` when the tool search tool is built in the Claude API Java SDK. The enclosing class, `ToolSearchToolRegex20251119`, comes from `com.anthropic.models.messages`. Tool search is non-beta, so the finished tool is added with `.addTool(...)` to a request that `client.messages()` sends.

```java
.addTool(ToolSearchToolRegex20251119.builder()
    .type(ToolSearchToolRegex20251119.Type.TOOL_SEARCH_TOOL_REGEX_20251119)
    .build())
```